One thousand tokens of reusable instructions are enough for prompt caching on six Fable and Mythos models served through the Claude API. Versions 5.2, 5.1 and 5 of Claude Fable and versions 5.2, 5.1 and 5 of Claude Mythos all accept a prompt for caching once it reaches 512 tokens. The same instructions would be processed uncached, with no error, on the one Mythos model whose threshold is four times as high. That model is Claude Mythos Preview, which requires at least 2,048 tokens.